The Analytics dashboard in claude.ai and OpenTelemetry export are two ways to track Claude Code usage from people who sign in with a Claude subscription plan, usage that the Claude Code Analytics API doesn't return. The dashboard is available on Team and Enterprise plans. OpenTelemetry export works on any plan. Both are alternatives to the Claude Enterprise Analytics API, which is restricted to Claude Enterprise organizations.